Turning Access Transparency off and later back on does not produce a second log or erase the first one. During the time it is off, every entry remains in place and can still be read through the same Compliance API endpoints, with no `404` caused by the organization having stopped. After it is enabled again, the same record picks up where it was. That is how the Access Transparency transparency log (beta) treats disenrollment.